A publisher of machinery manuals translates very long documents overnight. Its Java pipeline cuts each manual into pieces so that every answer fits under the output limit, then glues the pieces together, and the seams need manual repair.

Claude Platform offers a beta for longer answers in the Message Batches API, which processes Messages API requests asynchronously at 50% of standard prices. The beta `output-300k-2026-03-24` lifts the cap on `max_tokens`, the output limit of a request, to 300,000 for batches on supported models. Claude Opus 5.6 and Claude Sonnet 5.6 are not among them.

In the Claude Java SDK, the batch goes through `client.beta().messages().batches()`, with the beta named on the outer builder:

```java
import com.anthropic.models.beta.messages.batches.BatchCreateParams;

BatchCreateParams params = BatchCreateParams.builder()
    .addBeta("output-300k-2026-03-24")
    .addRequest(request) // a BatchCreateParams.Request
    .build();
```

Each request still sets its own limit with `.maxTokens()` on `Request.Params`.